**Choosing where fetchable URLs come from**

URLs that the Claude API web fetch tool may fetch come from three places: client tool results, server tool results and user messages. With no setting, all three contribute. To narrow them on `web_fetch_20250910` in the beta Messages endpoint, use the optional keys `client_tool_results`, `server_tool_results` and `user_input`, which map to those places in order and belong to the `url_sources` parameter.

```json
{
  "type": "web_fetch_20250910",
  "name": "web_fetch",
  "url_sources": {
    "client_tool_results": {"type": "none"},
    "server_tool_results": {"type": "none"},
    "user_input": {"type": "all"}
  }
}
```